**Quick check before I write this script: to see all the work items in one of my Claude API environments, I just GET the environment's `/work` path, right?**

Yes, that is the List Work Items endpoint in the Claude API's beta Environments API. It lists the work items in the environment whose ID you place in the path:

```
GET /v1/environments/{environment_id}/work
```

No work item ID is needed, since the request is scoped to the environment as a whole. If you instead want detailed information about one specific work item, add its ID and use Get Work Item, `GET /v1/environments/{environment_id}/work/{work_id}`.